A property-management startup uses Claude to triage tenants' repair requests. One engineer pastes a session ID into team chat, and a colleague who looks it up from his own terminal finds nothing. He starts to suspect that someone deleted it.

A workspace mismatch is the usual explanation. A token from an interactive `ant auth login` is bound to one organization and at most one workspace, and the Claude API shows only the resources that belong to that workspace. An agent, session or file created under a different workspace is simply out of view.

With `ant`, Anthropic's CLI, he checks the active workspace and then signs in to the one that created the session:

```sh
ant auth status
ant auth login --profile repairs --workspace-id wrkspc_01...
```

The second command stores the login in a profile named `repairs` and makes it the active profile.